A startup's first legal hire has no archive of past reviews. When a setup interview asks where finished work is stored, she has no folder to name and wonders whether the policy-checking feature is now useless to her.

It still works, in a narrower way. In the privacy-legal plugin from Anthropic's claude-for-legal repository, the policy-monitor skill falls back to direct-query mode if no output folder path is given or outputs aren't saved anywhere yet. In that mode she asks about a planned activity herself, with a question such as "we want to start doing X, does our policy cover it?"

What she lacks for now is the crawl sweep, which scans saved privacy impact assessments, data processing agreement reviews and triage results for practice that has drifted ahead of the written policy. The sweep has nothing to scan until she starts saving outputs.